To have the changes on a pull request branch analyzed, the potential issues scored, and actionable feedback posted straight to GitHub, a developer runs one command on that branch:

```
/code-review
```

Any pull request branch will do, and the whole automated review follows from that step. The command belongs to Code Review, a plugin available in the claude.com marketplace.